**Q: New to this, sorry if it's obvious. We keep a workspace per environment in the Claude Console, and I'd like a script to look after those workspaces and the keys our apps use. What do I call?**

Use the Admin API. It manages a Claude Console organization's workspaces, its Developer API keys and its members from code.

Two kinds of key are involved, and they are easy to mix up. Developer API keys are the ones your apps use to call Claude, in one workspace or several, and they are among the things the Admin API manages. A Console Admin API key manages the whole organization, and only admins can create one. Get the admin credential first, then write the script against the Admin API.